**Found the culprit. What about chats already in flight?**

*Our code was changing instructions mid-conversation, which made the Claude API reject Claude Sonnet 5.6 thinking blocks as "bound to a different conversation." Can I push one corrected `system` and `tools` set to everyone?*

Not to conversations that are already running. Each of those should keep receiving the `system` and `tools` from its own last successful request. A thinking block fails the prefix check when content before it changes after Claude produced it.

The code also has to stop making the change, because otherwise new conversations can hit the same 400 error. When instructions need updating partway through, send the update at the end of the conversation instead of editing what came earlier. Together these steps make the integration append-only, which is the long-term fix.